**Async tools: the three-step client pattern**

Async tools in Claude Managed Agents (beta) let a client keep messaging the agent while a custom tool runs. First, an `agent.custom_tool_use` event triggers a background start. Second, the client sends a `user.message` in the meantime. Third, it returns a `user.custom_tool_result` once the work is done. In this Python excerpt, `send_message` sends the message and `deploy` sends the result:

```python
case "agent.custom_tool_use" if event.name == "deploy":
    threading.Thread(target=deploy, args=(event.id, event.input)).start()
    send_message("While that runs, draft the release note.")
```

This code skips the call's permission outcome, so use it only with tools on `always_allow`.